Anthropic's Privacy Center explains how Anthropic uses inputs, outputs, and other information from commercial and consumer plans. It is the reference for how data retained from Covered Models, the Claude models designated for additional safeguards, is used. The material is split into two collections: Commercial Customers at https://privacy.claude.com/en/collections/10663361-commercial-customers and Consumers at https://privacy.claude.com/en/collections/10663362-consumers.